# Troubleshooting: Add Session Resource on Google Cloud (Anthropic managed)

Add Session Resource is the beta Claude API endpoint that mounts an uploaded file in the container of a Managed Agents session. Start by comparing your call with this reference request for Google Cloud (Anthropic managed):

```bash
curl https://claude.googleapis.com/v1/projects/$ANTHROPIC_GOOGLE_CLOUD_PROJECT/locations/global/workspaces/$ANTHROPIC_GOOGLE_CLOUD_WORKSPACE_ID/invoke/v1/sessions/$SESSION_ID/resources \
    -H 'Content-Type: application/json' \
    -H 'anthropic-version: 2026-10-21' \
    -H 'anthropic-beta: managed-agents-2026-04-01' \
    -H "Authorization: Bearer $(gcloud auth application-default print-access-token)" \
    -d '{
          "file_id": "file_011CNha8iCJcU1wXNR6q4V8w",
          "type": "file",
          "mount_path": "/uploads/receipt.pdf"
        }'
```

**You copied a command written for api.anthropic.com.** Two things differ. The URL moves to `claude.googleapis.com`, with the project, `locations/global`, the workspace and `invoke` placed before `/v1/sessions/$SESSION_ID/resources`. The bearer token is the output of `gcloud auth application-default print-access-token` in place of `$ANTHROPIC_API_KEY`. The JSON body can stay as it is.

**You are unsure where the workspace ID goes.** On this platform it is a segment of the URL path, following `workspaces/`.

**You dropped headers while porting.** The examples for this beta endpoint, including the Google Cloud one, send both `anthropic-beta: managed-agents-2026-04-01` and `anthropic-version: 2026-10-21`. Restore them so that your request matches.

**The file is not where you looked in the container.** Check whether the body set `mount_path`. A request without it uses the default location, `/mnt/session/uploads/<file_id>`. To pick a location such as `/uploads/receipt.pdf`, pass it in `mount_path`. The parameter also accepts null, but a string value cannot be empty or longer than 4096 characters.